**Q: Our peak-hour plan leans on Priority Tier. If I migrate the service to the newest Fable model, does that plan still hold?**

It doesn't if the target is Claude Fable 5.2. Priority Tier supports Claude Fable 5 but not Claude Fable 5.2, so an existing Priority Tier commitment doesn't cover requests you send to `claude-fable-5-2`.

Plan capacity for Claude Fable 5.2 separately from that commitment. A useful first step is checking your rate limits, since Claude Fable 5.2 has its own, apart from the one that Claude Fable 5 and Claude Fable 5.1 share. Do this before production traffic leaves `claude-fable-5`.